At the end of a run, the user should learn where the deliverable is and what can follow. Someone who ran Full Protocol mode is shown the protocol's location and the next steps, while someone who ran Research Only mode is shown where the research summary is and is offered the full protocol. Claude is also told to remind the user of the disclaimers about the preliminary nature of the protocol. That closing behavior is specified by the clinical-trial-protocol skill in the anthropics/healthcare repository on GitHub.